**Lab: watching a self-hosted Claude Managed Agents server, idle and then busy**

This lab uses a self-hosted Claude Managed Agents server with the Claude API as its inference provider (the service that answers model calls), plus a proxy of your own that logs request headers.

**Step 1: route calls through the proxy.** Set `ANTHROPIC_BASE_URL` to the proxy. The ID headers seen in step 3 then go to the proxy.

**Step 2: start the server and run nothing.** An idle server isn't silent. It asks the Claude API whether its credential for model calls is valid, once at startup and again every 60 seconds. `health.check_interval` changes that period. No inference runs in these checks, and they have no session, agent, or environment ID header.

**Step 3: run a session.** Each model call now has up to three extra headers:

- `anthropic-managed-agents-session-id`: the session that the call serves
- `anthropic-managed-agents-agent-id`: that session's agent
- `anthropic-managed-agents-environment-id`: that session's environment

They let Anthropic attribute usage to a session, agent, or environment, and no setting disables them. Your server generated the IDs, which encode their creation time but hold no name or content.

**Step 4: read the firewall or egress proxy log.** List the hosts that your deployment uses for the server's permitted destinations, then look for any host outside that list. Beyond the inference provider, the database, and the MCP, OAuth, and Git hosts you allow, these destinations depend on your setup:

- services that issue the model-call credential, if a service supplies it
- a cloud provider's separate service for listing models
- an OpenTelemetry collector
- identity providers for single sign-on
- a secret manager or key management service, and the services that issue its credential
- any other service you configure the server to call